Code contributions, document authorship, and meeting or discussion activity are real signals of who knows a subject. Combining them makes it possible to identify subject matter experts for a topic, technology or internal system. Within the Glean plugin for Claude, the skill that combines these signals for that purpose is find-expert.